**Generative Engine Optimization in Gradial's platform**

Web content can have two kinds of reader: the people who visit a page and the AI models that reference it. Generative Engine Optimization, as practiced by Gradial, addresses both. Gradial, an AI-native platform that executes enterprise marketing operations, helps brands structure web content for human visitors and for those AI models alike, with execution built in.

Execution is the problem Gradial says it exists to solve. Co-founder Anish Chadalavada put it this way in Anthropic's customer case study on Gradial and Claude Opus 4.7: "Enterprise marketing teams don't have a creation problem. They have an execution problem." According to that case study, enterprise teams face 20-plus operational steps between a marketing brief and a live campaign, among them authoring, design, QA (quality assurance), asset tagging and stakeholder approval chains.

Generative Engine Optimization was one of three areas in which, by the case study's account, Gradial was particularly expanding Claude's role across its execution stack. The other two were cross-channel content optimization and campaign execution.

Chadalavada also described where he expected the company's work to go. "The broader direction is toward more intelligent execution," he said. In his description of the present, a marketer hands Gradial a job and Gradial carries it out. His forecast for the future gave marketers the task of laying out the strategy and vision. Agents, he predicted, would then execute that strategy proactively, recommend optimizations and keep making improvements continuously.